Email Marketing Skills - Automations.app is a Claude marketplace plugin from Poptin whose scope extends to capturing new leads and testing. It designs lead capture popups and signup forms, and it plans A/B tests. The listing names ecommerce and SaaS as the kinds of business those A/B tests are planned for.